# How to run intake for an AI impact assessment with aia-generation

Step 2 of the `aia-generation` skill, in the `ai-governance-legal` plugin of Anthropic's claude-for-legal repository, is intake. It happens before any drafting and is meant as a conversation, not a form sent to the other party. Three of its question groups are set out below.

**Begin with the system.** Get a plain-language account of what the AI does, free of marketing copy. Find out which model or vendor powers it and whether it is fine-tuned or off-the-shelf. Identify the output as generated text, a score, a classification, a recommendation or an action.

Place the system in its workflow using one of three terms:

- *Assistive*: a human reviews the output.
- *Augmentative*: a human can override the output but usually doesn't.
- *Automated*: no human is in the loop.

**Turn next to the people affected.** Establish whether the output acts on employees, customers or third parties. Ask who bears the harm if the AI produces an error, be it a false positive, a false negative or a hallucination, and what the worst realistic case is. Check whether any vulnerable groups are disproportionately in scope; the skill names minors, job applicants, people in financial distress and patients.

**Then cover inputs and data.** Learn what data the AI takes in, whether any of it is personal data, and whose. Ask whether the model was trained on data from this company or is a foundation model with no company-specific training. Finally, trace where the input goes, and in particular whether it leaves the perimeter to a third-party model API.